A user's ability to send questions to Zoom AI Companion can be gained or lost, and an attempt to obtain it can fail. A Windows app on the Zoom Meeting SDK tracks these outcomes in its `IMeetingAICompanionQueryHelperEvent` subclass. As the partner-built Zoom plugin's example shows, a failed attempt to get the send-query privilege lands in `onFailedToRequestSendQuery`, which takes a `bool bTimeout`. Gains and losses are reported by the `canSendQuery` flag of `onSendQueryPrivilegeChanged`.

```cpp
void onFailedToRequestSendQuery(bool bTimeout) override {}
void onSendQueryPrivilegeChanged(bool canSendQuery) override {}
```